**Troubleshooting: the data is on the slide, but the audience misses the insight**

*Product: Claude for PowerPoint*

**Symptom A: a chart shows only one of two dimensions.** A regional landscape slide has a bar chart for four regions. The bars visualize market share, while the growth rates sit in the legend text. The most interesting finding, that "rest of world" has the smallest share but the highest growth rate, is hard to spot.

**Fix.** Tell Claude what is wrong and what viewers should see: "This chart is trying to show two things at once, market share and growth rate. Replace it with a visualization that makes both dimensions clear. I want the audience to immediately see which regions are large today versus which are growing fastest." In this case Claude replaced the bar chart with a clustered horizontal bar chart whose bars were scaled proportionally, making both dimensions visible without reading the legend.

**Symptom B: a table hides how companies compare.** Tables suit reference use but do not reveal relative positioning at a glance.

**Fix.** Ask for a two-by-two matrix, name the axes (revenue scale on the x-axis and growth rate on the y-axis, for instance), and have Claude plot each company from the table's data. The resulting quadrant chart uses native shapes and positioned labels, so you can move labels, adjust axes, or add a company without a rebuild.

**Symptom C: there is no chart yet.** Claude generates native PowerPoint charts from data already in the deck or from data you describe. Elements, colors, and labels can all be changed afterward directly in PowerPoint.